**Exercise: match each step of a dreaming workflow to its beta header**

Experimental features and new model capabilities reach the Claude API behind beta headers before they join the standard API. Dreams, the research preview feature of Claude Managed Agents that rebuilds an agent's memory store from past sessions, list `managed-agents-2026-04-01` and `dreaming-2026-04-21` as required. A complete workflow touches a third header as well.

For each step, name the header that the call uses.

1. Create a dream from a memory store and two sessions.
2. Retrieve the dream to check its `status`.
3. Review the output store with the Memory Stores API.
4. Start a new session with the output store attached.
5. Archive the finished dream.
6. Delete an output store that is not wanted.

**Answers**

- Steps 1, 2 and 5 hit dream endpoints and need `dreaming-2026-04-21`.
- Steps 3 and 6 are memory store calls, which use `agent-memory-2026-07-22`.
- Step 4 is a session call and uses `managed-agents-2026-04-01`, even though it names a memory store as a resource.

**Follow-up A.** A client sends only `managed-agents-2026-04-01`. Can it perform step 1? No. That header by itself grants no access to dreams.

**Follow-up B.** Which header must the developer add to this Python SDK version of step 5?

```python
client.beta.dreams.archive(dream.id)
```

None. The SDK sets the right header call by call, for dream, session and memory store endpoints alike, so the matching above is manual work only for requests made without the SDK.